An engineer at an events company is designing a Windows display that shows meeting participants as small tiles and one speaker at full size. She needs to know which frame sizes she can ask for.

In the Zoom Meeting SDK for Windows, `setRawDataResolution(...)` sets the raw video resolution. The Windows reference in the Zoom plugin, from Anthropic's knowledge-work-plugins repository, lists five available values:

```cpp
videoHelper->setRawDataResolution(ZoomSDKResolution_90P);    // 160x90
videoHelper->setRawDataResolution(ZoomSDKResolution_180P);   // 320x180
videoHelper->setRawDataResolution(ZoomSDKResolution_360P);   // 640x360
videoHelper->setRawDataResolution(ZoomSDKResolution_720P);   // 1280x720
videoHelper->setRawDataResolution(ZoomSDKResolution_1080P);  // 1920x1080
```

The number in each constant is the frame height in pixels. The smallest option is 160x90 and the largest is 1920x1080, so she might pick `ZoomSDKResolution_180P` for tiles and `ZoomSDKResolution_1080P` for the speaker. The method belongs to `IZoomSDKRenderer`, takes a `ZoomSDKResolution` and returns an `SDKError`.